A developer at an apparel company notices that shirt sizes look wrong after syncing with the ERP. He wants to check the product variants, stock levels and field mappings, and wonders whether Claude can reach catalog and setup details as well as orders.

The Pipe17 connector in the Claude marketplace lists tools covering products, inventory, customers and configuration, including:

```
get-product
get-products
get-product-variants
get-inventory
get-location
get-customer
get-customers
get-exception
get-automation
get-integration
get-schema-mappings
get-schema-mapping-context
```

The listing suggests asking Claude how a field maps between Pipe17 and a connected system, which is his question, and the tool list includes `get-schema-mappings` and `get-schema-mapping-context`. It also suggests asking what inventory a SKU has at every location, and `get-inventory` and `get-location` appear in the same list. He signs in with his Pipe17 account, and Claude acts as his Pipe17 user.